Aisha included the SDK's definitions header in her bot and wants to call methods on a participant object, but the header she opened names the class without defining it. The Zoom plugin's video-sdk/linux skill (anthropics/knowledge-work-plugins) explains why: in the Zoom Video SDK for Linux, `zoom_video_sdk_def.h` only forward-declares classes. The full definitions are in other headers, one for `IZoomVideoSDKUser`, one for the virtual audio classes, one for the video source and sender, and one for `IZoomVideoSDKChatMessage`, in that order below.

```cpp
#include "zoom_video_sdk/helpers/zoom_video_sdk_user_helper_interface.h"
#include "zoom_video_sdk/helpers/zoom_video_sdk_audio_send_rawdata_interface.h"
#include "zoom_video_sdk/helpers/zoom_video_sdk_video_source_helper_interface.h"
#include "zoom_video_sdk/zoom_video_sdk_chat_message_interface.h"
```

Aisha needs the first one for her participant object. The skill adds that the forward declarations may change between SDK versions, so she should always verify which helper headers contain the full class definitions in her copy.